Three people want the accessibility results for a museum's new exhibit page, and each wants a different file. The director asks Priya, the project manager, for a PDF, the budget officer wants a spreadsheet, and the developer prefers JSON.

Priya can serve all three with `/report`, a slash command in the Accessfy Accessibility Checker – WCAG 2.2 plugin from the Claude marketplace. The command saves an Accessfy accessibility report for a page or an HTML file. Six output formats are available: HTML, PDF, Excel, SARIF, Markdown and JSON. For the exhibit page, she saves the report as PDF for the director, as Excel for the budget officer and as JSON for the developer. HTML, SARIF and Markdown remain open to her if someone else asks for one of those.